An architecture firm's building-code assistant can run on any Opus model, and its cost model needs the hidden overhead that appears once Claude is given functions to call. That overhead is the tool use system prompt, which the Claude API includes automatically. With at least one tool provided, the token counts by `tool_choice` (`auto`/`none`, then `any`/`tool`) are:

- Claude Opus 5.6: 285, no `any`/`tool` count listed
- Claude Opus 5.5: 286, no `any`/`tool` count listed
- Claude Opus 5: 286, 406
- Claude Opus 4.8: 290, 410
- Claude Opus 4.7: 675, 804
- Claude Opus 4.6: 497, 589
- Claude Opus 4.5: 496, 588
- Claude Opus 4.1 and Claude Opus 4: 313, 315

Opus 4.7 has the largest counts of any listed model. Opus 4.1 is retired except on Claude Models on Google Cloud (Google managed) and Bedrock; Opus 4 is retired except on the former.